`chartkit`, the charting helper module of the graphing skill in Anthropic's claude-tag-data-viz plugin, is imported by adding the skill's `scripts/` directory to `sys.path`:

```python
import sys
sys.path.insert(0, "/path/to/graphing/scripts")
import chartkit as ck
```

The string `/path/to/graphing/scripts` is a placeholder, and Claude is told to substitute the real location. That location has to be given as an absolute path. A relative one is ruled out because the working directory is the user's project.